June 2026 was the planned date of the Model Context Protocol (MCP) specification release in which Roots, Sampling and Logging would first be marked deprecated. Roots tells a server which directories or files to operate on, Sampling lets a server request LLM completions through the client, and Logging carries log messages from server to client. The proposal that fixed this starting point was SEP-2577, a Standards Track document created 2026-04-14 that reached Final status. Protocol changes made after finalization are not reflected in it.